**reg-feed-watcher's "All quiet" message**

The `reg-feed-watcher` skill, in the regulatory-legal plugin of Anthropic's claude-for-legal repository, groups new regulatory items into three digest tiers: always material, review-worthy and FYI. For a check in which nothing ranks above FYI, the skill gives Claude a fixed line to report: "All quiet. [N] FYI items, nothing needing attention." The `[N]` stands for the number of FYI items found.